The Find Your Great connector for Claude limits each of its tools to the account that authorized the connection, according to its Claude marketplace listing. For that reason, the listing says, it can never read another member's data. Access is also reversible: the user can revoke it at any time from Settings → Connections.